**Q: Suppose I misremember a statute number or a deadline while setting up the product-legal plugin. Does it get saved as typed?**

A: Not without a check, where a check is possible. The cold-start-interview skill in Anthropic's claude-for-legal product-legal plugin tells Claude to sanity-check user-stated legal facts that it can check before writing them into the configuration. These include rule citations, statute numbers, case names, deadlines, thresholds, jurisdictions and registration numbers.

If your answer conflicts with Claude's understanding or with something you pasted, Claude is to surface the conflict, tag it `[premise flagged — verify]`, and ask you to confirm which version goes in the profile. The skill's stated reason is that a wrong fact written into CLAUDE.md, the plugin's configuration file, propagates into every future output.